**Q: `requires_action` sounds like my cue, so I put the approval logic in the `session.status_idle` handler of my PHP Managed Agents loop. Right place?**

Move it. In the Anthropic PHP SDK's streaming pattern for Claude Managed Agents (beta), you answer a paused call inside the `foreach`, at the tool-use event whose `evaluatedPermission` is `'ask'`. That event's `id` is the one the confirmation needs. An idle event with stop reason `requires_action` only tells the loop to keep streaming.

```php
use Anthropic\Beta\Sessions\Events\ManagedAgentsUserToolConfirmationEventParams;

foreach ($stream as $event) {
    if (in_array($event->type, ['agent.tool_use', 'agent.mcp_tool_use'], true) && $event->evaluatedPermission === 'ask') {
        $client->beta->sessions->events->send($session->id, events: [
            ManagedAgentsUserToolConfirmationEventParams::with(
                result: approve($event) ? 'allow' : 'deny', // your function; deny when unattended
                toolUseID: $event->id,
            ),
        ]);
    }
    if ($event->type === 'session.status_idle' && $event->stopReason->type !== 'requires_action') {
        break;
    }
    if ($event->type === 'session.status_terminated') {
        break;
    }
}
```

The `::with()` call as written needs SDK 1.0.0 or later.